**Is there a quick sanity checklist for Zoom Phone integrations before I spend hours debugging?**

Yes. The partner-built Zoom plugin in Anthropic's knowledge-work-plugins GitHub repository includes one in its phone skill, called the Zoom Phone 5-Minute Preflight Runbook. It is meant to be worked through before deep debugging of a Zoom Phone integration. Its seven steps run in this order:

1. Product prerequisites
2. App and OAuth
3. Integration surface
4. Event/data correlation
5. Migration posture
6. Security controls
7. A fast decision tree

The first six steps are items to confirm, such as licenses, scopes and webhook signature validation. The seventh maps four common symptoms to their likely causes. The file is `partner-built/zoom-plugin/skills/phone/RUNBOOK.md`.